**`rewindFiles()` on a resumed query in the TypeScript Claude Agent SDK**

`rewindFiles(checkpointId)` returns tracked files to a checkpoint, identified by a user message UUID from an earlier run. For a later rewind, call it on a new `query()` that resumes the saved session:

```typescript
const rewindQuery = query({
  prompt: "",
  options: { ...opts, resume: sessionId }
});

for await (const msg of rewindQuery) {
  await rewindQuery.rewindFiles(checkpointId);
  break;
}
```

The empty prompt opens the connection. Spreading the original `opts` keeps `enableFileCheckpointing: true` in effect. Files on disk change, but the conversation history and context remain intact.